To permanently remove a Claude Tag session, the stored record of Claude's work in Slack, an Enterprise plan organization with the Compliance API enabled calls the beta session delete endpoint from a terminal. The last path segment is the session's `id`, and the environment variable holds a Compliance Access Key scoped with `delete:compliance_user_data`.

```bash
curl --request DELETE "https://api.anthropic.com/v1/compliance/apps/sessions/remote/cse_01SdWvXyZaBcDeFgHjKmNp9Q" \
  --header "anthropic-version: 2026-10-21" \
  --header "x-api-key: $ANTHROPIC_COMPLIANCE_ACCESS_KEY"
```

Each session takes its own request. There is no way to reverse the deletion, and the status code that confirms it happened is `200`.